In Claude Managed Agents (beta), the `result` field of a `workflow_run.status_ended` event says how a workflow run, the execution of a program that an agent wrote to run many agents, came to an end. An error result nests an `error` object that has its own `type` and a `message`:

```json
{"type": "error", "error": {"type": "timeout_error", "message": "..."}}
```

The `message` text is safe to log. If `result.type` holds a value your client doesn't know, treat the run as having ended some other way. If `error.type` is unfamiliar, handle it as an error.